The **Let Claude Science run code on this computer** switch in the Claude desktop app, which enables running Claude Science code on your own machine, can be missing or grayed out. If you don't see it, update the app. If it is grayed out, or still absent after the update, ask for an analysis in a Claude Science chat. Then open the menu at the top that shows **Cloud computer** or your computer's name, and pick your computer.